**Q: I'm building an agent in Python and want to change its set of tools partway through a conversation. Did Anthropic's SDK ever add anything for that?**

It did, across two releases of the Anthropic Python SDK. Version 0.120.0, released on 2026-07-24, added tool addition and removal blocks along with `tool_change` events. Version 0.121.0, released on 2026-08-07, then added the beta named `mid-conversation-tool-changes-2026-07-01`. The date inside that beta name, 2026-07-01, is not the SDK release date; the Python SDK picked the beta up on 2026-08-07. To have the blocks, the events and the beta value all in your installed SDK, look to 0.121.0, since 0.120.0 came before the beta was added.